`/sandbox` is the Claude Code command that turns on Bash sandboxing, which runs Claude's shell commands inside limits set by the operating system. Sandboxing stays off until you enable it. Run the command inside Claude Code, then choose a sandbox mode:

```
/sandbox
```

On Linux and WSL2, install two packages before this step. The feature runs on macOS, Linux, and WSL2, and Windows users need to run Claude Code in WSL2. Bash sandboxing isn't a security boundary: anyone who can choose the commands Claude runs, for example through a malicious repository, can get around it.